Whether to receive refresh tokens is a decision, and four other items are pieces of configuration: a default workspace, an operator service account, client authentication, and a client ID. When a developer has settled the decision and the OAuth app has all four pieces, the Claude Console setup is done for Linked billing, the beta feature on the Claude API through which customers pay for a product's Claude usage from their own Claude organization.